Claude Code Desktop starts out off in a Claude Enterprise organization that uses customer-managed encryption keys (CMEK), yet an owner can enable it for local sessions. The control is on the Claude Code page under **Organization settings** in claude.ai. Claude Code on the web works differently: it stays off, and members can't start new sessions even after an owner turns the product on. Code Review is off as well, so it doesn't run on pull requests.